`GET`, `POST`, and `DELETE` are the methods on the workspace-membership subresource of a Workload Identity Federation service account (`svac_...`, a non-human identity) in the Claude Admin API. The first two use the collection path, while `DELETE` appends the workspace ID. The account itself sits one level up, where `GET` reads it and `POST` updates it.

```
GET    /v1/organizations/service_accounts/{service_account_id}/workspaces
POST   /v1/organizations/service_accounts/{service_account_id}/workspaces
DELETE /v1/organizations/service_accounts/{service_account_id}/workspaces/{workspace_id}
GET    /v1/organizations/service_accounts/{service_account_id}
POST   /v1/organizations/service_accounts/{service_account_id}
```